**Which types in the Claude API describe plugin errors and warnings from plugin marketplace validation?**

The Plugin Marketplaces reference, in the beta organization part of the Claude API documentation, defines these validation-related object types:

- `BetaPluginMarketplaceValidationPluginErrorObject`
- `BetaPluginMarketplaceValidationPluginWarning`
- `BetaPluginMarketplaceValidationPluginWarnings`

The last two names differ only by a final "s", but they are separate object types, so check which one your code refers to. Validation here means checking whether a plugin marketplace would synchronize into claude.ai without connecting or storing it. The Claude API offers that check through two endpoints, `POST /v1/organizations/plugin_marketplaces/validate_repository` for a public GitHub repository and `POST /v1/organizations/plugin_marketplaces/validate_archive` for a `.zip` upload.